A regression check at a library-software vendor keeps failing by roughly 70 tokens. It compares the input count of a catalog-entry agent with a hard-coded baseline, and the failures began when the team switched the agent to Claude Sonnet 5.

The gap is expected. Claude Sonnet 5 has a slightly higher default toolset overhead than the other supported models. For the computer use tool, `computer_toolset_20260801` adds about 4,590 input tokens on Claude Sonnet 5 and about 4,520 on the others. For the browser use tool, `browser_toolset_20260801` adds about 6,670 on Claude Sonnet 5 and about 6,610 on the others.

All four numbers are approximate and assume default members. The team should keep a baseline per model, taking the exact count from the response's `usage` or an advance estimate from the token counting endpoint.